**For a one-character fix, does Claude's text editor tool send the whole file back rewritten? Curious what the payload looks like.**

In Anthropic's example of a missing colon in `primes.py`, `claude-opus-5-6` targets a single line. It calls the text editor tool (`str_replace_based_edit_tool`, type `text_editor_20250728`) through the Messages API with this `input`:

```json
{
  "command": "str_replace",
  "path": "primes.py",
  "old_str": "    for num in range(2, limit + 1)",
  "new_str": "    for num in range(2, limit + 1):"
}
```

`old_str` is the text to replace and `new_str` is its replacement. Both strings keep the line's four leading spaces, and `old_str` must match the file exactly, including whitespace and indentation. Nothing has changed on disk at this point: your application makes the edit, confirms the match is at exactly one location, and returns the result to Claude.